Named keys are what each object in a Claude API structured outputs schema should contain, with every key written out. The TypeScript SDK example below uses Zod to list three of them:

```typescript
import { z } from "zod";

const ShipmentSchema = z.object({
  carrier: z.string(),
  destination: z.string(),
  delivered: z.boolean()
});
```

Claude has `carrier`, `destination`, and `delivered` to fill. Modeling the same data as a map, dictionary, or record type would remove that list, since such types name no keys. The advice covers nested objects as well as the outer one.